An architecture firm's assistant calls an MCP server that returns links to drawings, and the developer scrapes those links from the result text to build a file list. With the TypeScript Agent SDK she can drop the scraping. When an MCP tool's result contains `resource_link` blocks, Claude receives each link as a line of text in the `tool_result` block, while the `SDKUserMessage` field `tool_use_result` is an object with a `resourceLinks` array of `SDKMcpResourceLink` entries.

```typescript
const result = message.tool_use_result as { resourceLinks?: SDKMcpResourceLink[] } | undefined;
const links = result?.resourceLinks ?? [];
```

The array requires Agent SDK v0.3.257 or later. Claude Code omits it when the result has no links and on results from subagents. It keeps at most 50 links per result and stops adding links once the array reaches 64 KiB of serialized JSON, so the list can be shorter than what the server returned.